The ANJU Singapore Property Search plugin for Claude includes two components. One, named Anju, connects to anjuspace.com. The other, `anju-property-search`, searches ANJU for Singapore homes to buy or rent, covering HDB flats, condos, executive condos and landed houses, and it helps the user decide between the homes it finds.